**Q: If my status line script is still running when Claude Code wants to refresh, does the old run get to finish first?**

It doesn't. When a new status line update triggers while a slow script is still running, Claude Code cancels the in-flight script. Since Claude Code displays a script's output only after the script exits with code 0, you shouldn't count on a long run reaching the screen. Slow scripts also block the status line from updating until they complete, which leaves stale output. The script runs frequently during active sessions, so keep it fast and cache slow operations such as `git status`.